**`maxInputTokens` on a model object (Claude API PHP SDK)**

`maxInputTokens` is the property that gives a model's context window in the Claude API PHP SDK. It is read from the model object that `$client->models->retrieve($id)` returns, a call that fetches a single model when given its ID, such as `claude-opus-5-6`.

```php
$model = $client->models->retrieve('claude-opus-5-6');
echo $model->maxInputTokens, "\n";  // context window
```